Data scientists at a biotech startup report that signing in to AWS from Claude Desktop on third-party (3P) fails. The admin wrote every firewall rule with the region where Amazon Bedrock inference runs, but the company's single sign-on lives in another AWS region.

With Amazon Bedrock, IAM Identity Center sign-in and token refresh use these hosts:

- `portal.sso.<sso-region>.amazonaws.com`
- `oidc.<sso-region>.amazonaws.com`

They are needed for in-app AWS sign-in and for named profiles that use IAM Identity Center. The `<sso-region>` value is `inferenceBedrockSsoRegion`, or the profile's `sso_region`, and it can differ from the inference region. The admin looks up that value and rewrites the two rules with it.

Two further hosts, `sts.amazonaws.com` and `sts.<region>.amazonaws.com`, handle STS token exchange. Claude Desktop on 3P with Amazon Bedrock needs them for profile auth only, so the admin allows them if devices authenticate with an AWS profile.